**Q: Do we have to register a GitHub OAuth app before people can use GitHub in Claude Desktop on 3P?**

No, that part is optional. The bundled GitHub connector is turned on by a `managedMcpServers` entry with `server` set to `github`, which the in-app configuration window calls **GitHub**.

```json
{
  "name": "github",
  "server": "github",
  "clientId": "<GitHub OAuth app client ID>"
}
```

If you supply `clientId`, it is a GitHub OAuth app client ID, and device flow must be enabled on that app. If it is blank, people connect with their GitHub CLI sign-in after running `gh auth login`. Claude then gets all of that sign-in's access, within `toolsets`, `readOnly` and `toolPolicy`. A `scope`, or a `host` with a port, needs a `clientId`. Older versions drop an entry without `clientId`, so update them first.